`--max-items N` and `--transform id -r` make list output from `ant`, Anthropic's Claude API CLI, easy to script. The second prints one bare ID per line, a format that composes with `xargs`. The first bounds the total result set, so no pipe through `head` is required. `--limit` is not a substitute, as it only sets the server page size. Together they capture one Claude Managed Agents (beta) agent ID:

```sh
FIRST=$(ant beta:agents list --transform id -r --max-items 1)
```